A catering platform's developer wants to tag the colleague behind each security sign-off in a follow-up message, but the person field is empty on every entry.

The key's scopes are the first suspect. The Compliance API's Security posture endpoint accepts a Compliance Access Key with `read:compliance_org_data` or `read:org_audit`, but `attestation.attested_by` is `null` unless the key holds `read:compliance_user_data` or `read:org_audit`. With either of those, it can look like this:

```json
"attested_by": {
  "type": "user_actor",
  "user_id": "user_01WxYzAbCdEfGhJkMnPqRsTu"
}
```

`type` is always `user_actor`, and `user_id` begins with `user_`. The message template still needs a fallback for a missing person. Even with the right scope, `attested_by` is `null` when that account has been deleted or is being deleted, or when the endpoint does not return who attested for the organization.